**Finding definitions, references and implementations in Claude Code**

Suppose Claude needs to know where a symbol is defined, where it is referenced, or what implements an interface. It might also want the type at a given position, the symbols in one file, a workspace-wide search by symbol name, or a call hierarchy. In Claude Code, all of these go through the LSP tool, which Claude calls directly and a language server answers. You need a code intelligence plugin for the language, and cloud sessions leave the tool inactive.